**Q: In the Zoom Video SDK for Windows, muting takes a user argument and is a different call from dropping off audio altogether. Do I have that right?**

Yes. `IZoomVideoSDKAudioHelper`, returned by `getAudioHelper()` on the `IZoomVideoSDK` object, has separate methods for the two. `startAudio()` connects to audio and `stopAudio()` disconnects, while `muteAudio(user)` and `unmuteAudio(user)` mute or unmute the user you pass in.

The same helper handles devices, according to the Windows API reference in the Zoom plugin of Anthropic's knowledge-work-plugins repository. `getMicList()` and `getSpeakerList()` list the available microphones and speakers, and `selectMic(deviceId, name)` and `selectSpeaker(deviceId, name)` pick one. The connect, mute and select methods all return `ZoomVideoSDKErrors`.